**Two Perspectives from AES on AI and Safety Audits**

Anthropic's case study of AES, an energy company that automates internal safety audits with Claude on Google Cloud, quotes two members of the company's data science staff. One speaks mostly about strategy and the other about how the system performs.

**Dr. Sean Otto, Senior Director of Data Science and Analytics**, framed the problem as one of multiplying equipment. A traditional power plant might have one large turbine producing a gigawatt, he said, while a wind turbine generates only 1.5 megawatts. By his account, AES is now managing 75 separate assets where it once maintained a single piece of equipment. His view of generative AI (GenAI) centers on processes: "The power of GenAI is in process improvement." He also sees AI changing a traditionally conservative industry. "AI is important because it's driving innovation and pushing people to question traditional ways of doing things," he said. "We're reimagining processes that have been unchanged for decades."

**Dr. Marwan Sherri, Data Scientist**, spoke about speed and accuracy, which were a critical factor in choosing Claude. He called Claude "accurate and quick" and said AES needed the audit process "to be 100 times faster than a human." AES has seen a 10-20% improvement in audit accuracy, and Sherri attributed it to the focus on details shown by the AI agents that carry out the audits. His remarks concern AES's deployment, for which no Claude model version is given. The case study adds that this accuracy serves the company's core value of safety by protecting employees and assets.